A retired bus driver named Harold suspects that his money is leaking somewhere. One store may have billed him twice, the internet bill seems higher than it used to be, and his purchases are spread over a bank account and several cards.

Anthropic describes Personal Finance in Claude, its beta feature for connected bank and card accounts, as able to help with each of these. It can add up spending across accounts, which gives Harold a total without combining statements by hand. It can point to charges that hit twice or to a bill that has crept up. It can also build a spending chart or a calendar of what's due. Harold connects his accounts and asks in his own words, and Claude answers from his balances and transactions. The beta was announced on November 5, 2026 for Pro, Max, and Ultra plans in the US.